On his first week at a new job, Samuel inherits a C++ video-calling app and faces dozens of unfamiliar class names. He wants to know which handful everything else hangs from.

For the Zoom Video SDK for Windows, the API reference in the partner-built Zoom plugin (anthropics/knowledge-work-plugins) groups five classes as the core SDK. `IZoomVideoSDK` is the main singleton object, responsible for session creation, callbacks and features. `IZoomVideoSDKSession` is the session information interface. `IZoomVideoSDKDelegate` carries the event callbacks for session events. `IZoomVideoSDKUser` is the user object interface, and `IZoomVideoSDKUserHelper` is the user management helper.

They connect in a chain that starts at the singleton, which `CreateZoomVideoSDKObj()` returns. From it, `addListener(delegate)` registers event callbacks, `getUserHelper()` returns the user helper, and `getSessionInfo()` returns the session, which leads to the current user:

```cpp
IZoomVideoSDKUser* myself = sdk->getSessionInfo()->getMyself();
```